The bill is too high, or the answers arrive too slowly, and in neither case may the Claude app's quality slip. An eval built with `/claude-api build-eval` provides the quality measurement, and the claude-api skill has a workflow for each complaint. Cutting response time while quality holds is the work of `/claude-api latency-optimize`. For cutting spend under that same quality condition, the workflow is `/claude-api cost-optimize`.